**`result_index` (TypeScript Agent SDK v0.3.268 or later)**

`result_index` is an optional number on `SDKResultMessage` that gives the result's position in the run's delivery order. Numbering begins at 0 and continues across every result the process writes, and the field is present on the success arm and the error arm of the type alike. A number is used up even when writing that result fails. If the values you receive skip one, a result was lost. The field requires Agent SDK v0.3.268 or later.

```typescript
if (message.type === "result") {
  console.log(message.result_index);
}
```